`allowed_domains` and `blocked_domains` restrict which sites the `web_search` and `web_fetch` tools may reach in Claude Managed Agents (beta). Both are set on the toolset's `configs` entry. They are not always the only limit: when the session's environment uses `limited` networking, the environment's own `allowed_hosts` also applies to these two web tools, so the environment settings need a look as well.